**On Opus 4.8 my Go code left `Thinking` empty and the model didn't reason. I switched to Claude Opus 5 and thinking seems to be happening anyway. Is that a bug?**

It's the expected behavior, because the default changed between those models. On Claude Opus 5, thinking is on by default. Leaving `Thinking` unset in the Anthropic Go SDK's `MessageNewParams` runs adaptive thinking, the mode where Claude decides when and how much to reason. That's equivalent to sending `anthropic.ThinkingConfigParamUnion` with `OfAdaptive` set. On Opus 4.8 and Opus 4.7, the same unset field meant no thinking.

To get a request without thinking on Opus 5, disable it explicitly, which is accepted only at effort `high` or lower:

```go
Thinking: anthropic.ThinkingConfigParamUnion{OfDisabled: &anthropic.ThinkingConfigDisabledParam{}},
```